During live online auctions, bidders ask a chat assistant quick questions about lots, and answers are useless once the hammer falls. The assistant's Claude Sonnet 5 configuration skips the reasoning step before a reply, and the developer wants the same behavior after upgrading.

On Claude Sonnet 5.5, launched September 28, 2026, the setting for turning off up-front thinking changed. The value `"disabled"` gave way to `"between_tools"`:

```json
{
  "model": "claude-sonnet-5-5",
  "thinking": {"type": "between_tools"}
}
```

This fragment shows only the two relevant request fields. One condition came with the new value: it applied at `high` effort or below, where effort is the level set with the effort parameter. The developer should therefore change the `thinking` type and confirm, in the same edit, that the assistant's requests do not set effort above `high`.